Choosing a linter by file extension is how the example `code-quality` Claude Code plugin checks changed code. A `case` statement inside a loop over the changed files runs one of two commands:

```bash
npx eslint "$file" --quiet             # *.js|*.ts
python -m pylint "$file" --errors-only # *.py
```

A failing linter run triggers `ISSUES=$((ISSUES + 1))`, so the `ISSUES` variable, which starts at 0, rises by one per failing file. The loop belongs to `validate-commit.sh`, the bash hook script in the plugin-structure skill's standard plugin example, published in Anthropic's anthropics/claude-plugins-official repository.